A reader of an html-plan page can leave a decision untouched and still have answered it in full, because the author has already marked a preferred option. That option is shown with a "suggested" tag, which makes "I changed nothing" a complete reply. Every radio group needs such a recommendation, according to the html-plan skill in Anthropic's claude-plugins-community repository. The author records it with the `checked` attribute on an input inside the `doc-ask` block.

```html
<input type="radio" name="retry" value="3" checked>
```